**Q: If a supplier never replies to an RFQ, claude-for-manufacturing marks them as declined and removes the row. Yes?**

Neither happens. The supplier-bid contract in Anthropic's claude-for-manufacturing plugin requires the `supplier-quote-request` comparison to keep a row for a supplier that has sent no bid. That row reads "no response" and shows the due date along with how many days have passed since it. The supplier is never labelled "declined", and the row is never dropped. Silence is also carried forward to the buyer's decision: the selection record has a required `not_responded` field listing suppliers with no bid at decision time, which is an empty list when everyone responded.